**SessionStart source `"fork"` and related data changes in Claude Code 2.1.214**

SessionStart hooks in Claude Code report a source value for how a session began. As of version 2.1.214, a session that begins as a fork reports `"fork"`, where it used to report `"resume"`. Two other data additions shipped in that release. Memory file frontmatter gained an ISO `modified` timestamp, and the `subagentStatusLine` payload gained reasoning effort, so custom agent rows can render both model and effort.